The CodeWords plugin for Claude can produce two kinds of things, according to its Claude marketplace listing. One is a full-stack web app deployed to the user's own URL. The other is a backend automation that connects to outside services. Slack, Gmail, and Notion are the three services the listing names, and it adds that such automations connect to "hundreds of other services" as well.